Claude's Microsoft 365 connector needs a Microsoft account to be connected only once. From then on, Claude can use it in any conversation where the connector is turned on, and that includes conversations in Claude for iOS and Claude for Android. One condition governs where the connection is made: a personal Microsoft account on a Free, Pro, Max, or Ultra plan has to be connected using Claude on the web.